**A config value inherited from the old model**

A subtitle-checking service has one line in its configuration that nobody has touched since it was tuned on Claude Opus 5.5: the value that sets how much the model thinks. The team is switching to Claude Opus 5.6 and plans to carry the value over unchanged.

That value is the effort level, `output_config.effort` in the Claude API. A given level doesn't produce the same amount of thinking on Claude Opus 5.6 as on Claude Opus 5.5, so the earlier tuning needs repeating.

The team starts from `medium`, the default, and gathers a batch of real subtitle files. It runs the batch at several levels and makes sure that `low` is one of them. For each level it records three things: the quality of the checks, the tokens used, and the cost per task.